**We're moving an agent from extended thinking to adaptive thinking. At which points in a tool loop does Claude think under each one?**

A tool loop in the Claude API has two points to compare: before the first tool call, and after a tool result comes back.

Adaptive thinking is conditional at both. Claude thinks before the first call when the request calls for it, and after a tool result when that result calls for it. This holds on every model that has adaptive thinking.

Extended thinking, now deprecated, always thinks before the first call. After a tool result, it thinks only with a beta. After migrating, stop assuming that a thinking block always precedes the first call.